`CLAUDE_CODE_SESSION_ACCESS_TOKEN` is the environment variable in which every Claude Code session in a self-hosted environment (public beta, Team and Enterprise plans) receives a JSON Web Token (JWT) signed by Anthropic. Internal services verify it to confirm that a request came from a session in your environment and to learn which user or service identity created the session. One exception applies: by default, a session behind a self-hosted Agent Proxy gets a token that works only through the proxy, and your services can't verify it. Register the runner directly if you need verifiable session tokens.